**Q: I've built tools like this before, so I'd guess the corporate-legal plugin tracks the current matter in a hidden state file somewhere. Which file should I look for?**

No such file exists. In the `matter-workspace` skill of Anthropic's claude-for-legal corporate-legal plugin, the single source of truth is the `Active matter:` line under `## Matter workspaces` in the practice-level CLAUDE.md, at `~/.claude/plugins/config/claude-for-legal/corporate-legal/CLAUDE.md`. Running `/corporate-legal:matter-workspace switch <slug>` edits that line so that it names the chosen matter. Running `/corporate-legal:matter-workspace none` detaches from any active matter by setting the line's value to `none — practice-level context only`. To see which matter is active, read that one line.